Opening a fresh chat is one remedy when a Claude conversation has grown too long for the context window, Claude's working memory for that chat. Another is moving the work into a feature such as projects, which load only relevant content and so handle larger amounts of information more efficiently. The limit that these two remedies address is the length limit, which applies to an individual conversation, unlike usage limits, which span all conversations.